"That's just how things work here" becomes a whole team's default answer to systemic inefficiencies once a culture of resignation sets in, according to Anthropic. The path to that culture starts with maintenance work, which keeps teams fighting fires when they could be shipping new features. Engineers working on outdated systems lose motivation, and burnout speeds up. Anthropic calls the maintenance trap a vicious cycle and describes it under the heading of decreasing developer productivity in its Code Modernization Playbook.